A developer has built a coding assistant for a small software team. When it starts the full test suite, which takes several minutes, the chat freezes. A user types "which file did you just change?" and watches a spinner until the tests end, because Claude can't answer or do other work while that tool call is open.

Async tools on the Claude Messages API address this. The application doesn't hold its reply until the tests finish. It answers the slow call right away with a `tool_result` block whose `status` is `"running"`, and Claude keeps working. When the suite completes, the application sends the real output in another `tool_result` block for the same call. The application also declares the wait tool in `tools`, which Claude calls when it has nothing left to do until a result arrives.